Everything at a drone-photography marketplace lives on AWS, so its new shot-list agent, built on Managed Agents, is expected to live there too. The developer wants to see each turn and each tool run laid out in order rather than piecing them together from timestamps.

OpenTelemetry tracing provides that view. In a Managed Agents session, each agent turn is a span (one recorded step), and a turn generally contains spans for its model requests and the tools that the API runs.

Three AWS options exist, and only one fits. Claude Platform on AWS lists OpenTelemetry as available for both Managed Agents and the Messages API, on all models. Amazon Bedrock and Amazon Bedrock (bedrock-runtime) list it for the Messages API alone. He picks Claude Platform on AWS for the shot-list agent.